**What fields are on an action instance? Email-agent demo, claude-agent-sdk-demos.**

An action instance is what the chat agent creates when it fills an action template with parameters. The conceptual example in the demo's Actions Specification (v2) has eight fields:

```typescript
{
  instanceId: "act_abc123",
  templateId: "send_payment_reminder_acme",
  label: "Send payment reminder to ACME Corp for Invoice #2024-001",
  description: "Invoice #2024-001 ($5,000) is 15 days past due",
  params: {
    invoiceNumber: "INV-2024-001",
    amount: "$5,000",
    dueDate: "December 15, 2024",
    daysPastDue: 15
  },
  style: "primary",
  sessionId: "session_xyz",
  createdAt: "2025-01-06T10:30:00Z"
}
```

`instanceId` identifies this particular instance, while `templateId` points to the template it uses. The button shows `label`, `description` adds context, and `style` sets the button styling. The pre-filled `params` object goes to the template's handler, `sessionId` ties the instance to a session, and `createdAt` records when it was made.